The archive and delete calls for vault credentials in Claude Managed Agents (beta, header `managed-agents-2026-04-01`) end a credential's use for good. Applied to a vault, either call does the same to each credential inside it. With a key from the session's organization, the errors for `limited` cloud sandboxes do not block these calls, but creating the replacement from that sandbox can fail with any key. Do not start a replacement there. Send the removal and the creation from your own machine, CI or servers.